As employment counsel I'll be quoting statute numbers and thresholds from memory during setup. My understanding is that the employment-legal plugin checks those before saving them. Correct?

Correct, where a sanity check is possible. The cold-start-interview skill of the employment-legal plugin in anthropics/claude-for-legal tells Claude to verify user-stated legal facts before writing them into the configuration. That covers rule citations, statute numbers, case names, deadlines, thresholds, jurisdictions and registration numbers. If your statement conflicts with Claude's understanding or with something you pasted, Claude is to surface the conflict and leave the choice to you, along these lines: "You said the threshold is X; my understanding is Y — can you confirm which goes in the profile? `[premise flagged — verify]`"